Remote session endpoints in Anthropic's Compliance API, one of the two groups used to retrieve session transcripts, are governed by two request budgets. The first is the limit of 600 requests per minute for each parent organization, shared by every key, linked organization and `/v1/compliance/*` endpoint. The second is an additional budget layered on top of it. The local session endpoints, the other group, carry no second budget and count only against the shared 600-per-minute limit.